# Review comments on a draft team README for Claude Managed Agents

Priya drafted a getting-started README for Claude Managed Agents, Anthropic's hosted agent product, where each run of an agent is a session. Four lines drew comments.

> "Collect your GitHub token first, and paste it in when GitHub comes up during agent design."

Onboarding splits this into two moments. When the design first makes a credential relevant, for example when a GitHub MCP server is suggested, the credential is only flagged. Collection happens a single time, at session setup.

> "The token is active once the agent config is written."

Please move this to the session step. A credential binds in the `sessions.create()` call, and a smoke test at session setup is what exercises it.

> "Describe the sandbox inside each agent's config."

The sandbox belongs in the environment config, which is a separate object from the agent config. An environment config is reusable across agents, so our changelog agent and our issue-labeling agent can both use the same one.

> "The onboarding command always runs an interview."

That holds only when nothing follows the subcommand. The README should show the two other forms as well:

```
/claude-api managed-agents-onboard https://...
/claude-api managed-agents-onboard deep-researcher
```

The first takes the URL of a web page, and that page stands in for the interview. The second takes the name of a quickstart template, here `deep-researcher`. Template names are not free text: each one is the file stem of a quickstart template in the `claude-api` skill, so a made-up label such as a project nickname is not a valid name.